Requests from Claude Tag can leave without the credential they used to carry when a Bundle rule that allows them overlaps with that credential. Usually the overlap is harmless and the credential is still attached, but certain channels can lose it, including ones set to channel-only access. Administrators working with Anthropic-hosted environments avoid the problem by leaving credential-matched requests alone and creating no allow entry for them. This guidance applies to domain entries in the Claude Tag API, a beta feature for Claude Enterprise organizations only.